"Prompting Claude Fable 5.2" offers prompt text and advice for two models, Claude Fable 5.2 and Claude Mythos 5.2. Its topics are effort, early stopping, approvals, code ownership, progress updates, subagents, built-up caution, instructions and harnesses written for earlier models, and reports and refusals. The guide also says in what order to apply the advice. It is part of the Claude Platform prompt engineering docs at `https://platform.claude.com/docs/en/build-with-claude/prompt-engineering/prompting-claude-fable-5-2.md`.